`extract_code_and_response` in the Claude Cookbook recipe "Using Haiku as a sub-agent" (March 13, 2024) is a Python function that separates `<code>`-tagged code from the prose of a Claude response. When it finds both `<code>` and `</code>`, the prose it returns is only what came before the opening tag:

```python
def extract_code_and_response(response):
    start_tag = "<code>"
    end_tag = "</code>"
    start_index = response.find(start_tag)
    end_index = response.find(end_tag)
    if start_index != -1 and end_index != -1:
        code = response[start_index + len(start_tag) : end_index].strip()
        non_code_response = response[:start_index].strip()
        return code, non_code_response
    else:
        return None, response.strip()
```

Anything Claude wrote after `</code>` is left out of `non_code_response`.